Volunteers at an animal shelter type questions into a small scheduling app, and its developer wired the app so that a background listener starts at boot and waits for them. The listener keeps exiting before anyone has asked a thing.

That listener is Anthropic's reference custom tool loop for Claude Managed Agents in TypeScript (the `client.beta.sessions` API), which answers the agent's calls to tools that run in the developer's own code. It does not wait for work to arrive. On starting, it reads the session history, and if the last turn recorded there is over, it ends at once.

The fix is a change of order: send the `user.message` event with `client.beta.sessions.events.send`, and only then start the loop. The simpler streaming example for custom tools works the other way round, opening the stream before the message is sent, so code adapted from it needs reordering.